Project tags in Claude Enterprise, such as a `cost_code` value on a project, can be changed by anyone who can edit the project. Editors can also clear a tag unless it is required, and there is no way to lock a tag. Making a tag required for projects affects only new projects created on the web; existing projects are not affected. On the web a required tag's value can be changed but not removed, although the Admin API (beta) can still remove it.